**Sending images to Claude Code over Telegram**

An image sent as a photo is compressed by Telegram. When the original file matters, the Claude Code Telegram plugin's README advises sending it as a document (long-press, then Send as File). For inbound photos, the assistant learns the location from the `<channel>` notification, which carries a local path that it can `Read`. The plugin downloads those photos into `~/.claude/channels/telegram/inbox/`.